After the CLI process behind a session restarts, a host written with the Claude Agent SDK for TypeScript could keep showing background tasks cached from the earlier process, because nothing arrives at startup to overwrite them. The fix is to clear the cached set on every start or restart of that process and let the next change in membership repopulate it. The repopulating message is `background_tasks_changed`, whose `tasks` array is the full live set and which requires Claude Code v2.1.203 or later.